**Plugins synced from claude.ai in Claude Code name conflicts**

A plugin synced from claude.ai has the lowest precedence when plugin names collide in a Claude Code terminal session. When an enabled plugin from another origin has the same name, such as a marketplace install or a skills-directory plugin, Claude Code loads that plugin and reports the synced copy as not loaded. To use the claude.ai copy instead, disable your own copy.